**From static answers to actions in customer support**

Business hours and coverage lists can be written into a prompt ahead of time, but a personalized insurance premium depends on details that the customer supplies during the chat. For jobs of that second kind, where an agent has to retrieve data on demand or perform an action, the Claude API offers client-side tool use, in which the application executes the tools that Claude requests. Before writing any definitions, list the outside tools and APIs that the support prompt should rely on.